**We run Claude on Google Cloud. Can the API retry refused requests on another model for us there?**

*Our app calls `claude-sonnet-5-5` and `claude-opus-5-6`.*

Yes, provided you're on Claude Models on Google Cloud (Anthropic managed). The feature is called server-side fallback: the API retries a refused request on another model and returns a single response. It's in beta on that platform and in beta on the Claude API, and you enable it with the beta header `server-side-fallback-2026-07-01`.

Both of your models are covered. The full set of supported models is:

- Fable: `claude-fable-5-2`, `claude-fable-5-1`, `claude-fable-5`
- Mythos: `claude-mythos-5-2`, `claude-mythos-5-1`
- Opus: `claude-opus-5-6`, `claude-opus-5-5`, `claude-opus-5`
- Sonnet: `claude-sonnet-5-6`, `claude-sonnet-5-5`